**Is there a way to get our private plugin marketplace to staff without everyone setting up git credentials?**

Yes, if your organization is on a Team or Enterprise plan. Besides having people run `/plugin marketplace add` in Claude Code, you can distribute the marketplace from claude.ai, using the **Marketplaces** tab or page under **Organization settings**. This route is called organization sync. It reads the repository via the GitHub or GitLab connection your organization has on claude.ai, so the git credentials on each user's machine play no part. Expect tighter rules than the add command has: on github.com and gitlab.com the repository has to be private or internal, only some plugin source types are accepted, and a plugin with a top-level `bin/` directory is rejected.